# Worked example: chasing a bug with a Claude Code agent team

Maya has enabled agent teams, an experimental Claude Code feature that is off by default, and is working in an interactive session. A test fails intermittently, and she has three theories. Debugging with competing hypotheses is one of the strongest uses for a team, because teammates can test theories in parallel.

She starts the team by describing the task and the teammates in plain language:

```text
The checkout test fails intermittently. Spawn three teammates to test
different theories: one on timing, one on shared test data, one on caching.
```

Her session acts as the lead. It has the Task tools, so Claude populates a shared task list, then spawns the three teammates and sets them exploring.

The teammates are listed in the agent panel under her prompt input. Maya uses the up and down arrows to select the caching teammate and presses Enter, which opens its transcript and lets her message it directly. It is heading down an irrelevant path, so she presses Escape. Inside a teammate's transcript, that key interrupts the teammate's current turn. In the panel itself, Escape would only have cleared her selection.

The timing teammate finishes first. Its row remains in the panel because others are still working, so she selects it and gives it a follow-up task.

Later, every agent is idle, and after 30 seconds the idle rows hide. Nothing has shut down: a hidden teammate keeps running, stays addressable, and shows up again on its next turn. When the exploration is finished, Claude synthesizes the three sets of findings.